Saving a note for a later session is, from the agent's side, plain file work in Claude Managed Agents. The agent opens and writes files in a directory inside its container, using the same file tools it uses for other files. It learns of the directory from a system-prompt note that announces the mount. Behind that directory sits a memory store, the public beta collection of persistent text documents, which gets mounted when the developer lists it in the session's `resources[]` array.